**Q: I was about to save my GitHub token as a network secret so Claude Code cloud sessions can reach my repos. That's the right place for it, yes?**

No, skip that step. A separate GitHub proxy authenticates requests to GitHub from cloud sessions, so you need no network secret for it. Anthropic's agent proxy, which adds network secrets (stored API keys) to matching requests, never attaches one to a GitHub request anyway.

The agent proxy also leaves secrets off requests to some content delivery networks (CDNs), namely those requests that skip the proxy, and off Claude Code's telemetry export. If your OpenTelemetry collector requires a credential, a network secret won't supply it. The Anthropic API and several public package registries are excluded too.